**Five minutes to reuse cached work in Claude**

Five minutes is how long Claude's stored work stays available for follow-up requests, as Claude Academy's course on Claude with Google Cloud's Vertex AI describes it. An application that sends a piece of content only once gets nothing from that window, while one that keeps resending identical content can read the stored work and get cheaper, faster requests. Resending of this kind is very frequent in real applications. The 5-minute figure is the lifetime of the cache used by Claude's prompt caching feature.